Skills and tool search both load detail on demand, which lets a Claude API agent's fixed context stay small as the agent expands. Skills defer task-specific instructions: a skill's description is in context by default, and Claude reads its full `SKILL.md` when the task needs it. Tool search defers tool schemas: Claude searches the tool set and loads the relevant ones only.